**Changing Anrok records from Claude**

Creating a transaction, adding a customer, uploading a certificate and mapping a new product to the right tax category all change tax data rather than only viewing it. Claude can carry out these four actions in Anrok through the Anrok plugin in the Claude marketplace. The same plugin also reads data, including transactions, filings and exemption certificates, which matches its description as a way to "Read and update Anrok tax data".